**Messages to a teammate waiting on an API retry**

A message inside a Claude Code agent team (experimental) does more than deliver text when its recipient is an in-process teammate waiting to retry a failed API request. The message wakes that teammate, and it retries immediately instead of waiting for the full retry delay. The sender can be the lead, which is the session coordinating the team, or another teammate. In-process mode is the default display mode, in which teammates appear in the agent panel below the prompt input.